**Where the Zoom plugin keeps guidance that spans products**

Some Zoom integration questions cut across products, such as comparing app models, understanding authentication context and scopes, weighing marketplace considerations, or deciding between the API and MCP. In the partner-built Zoom plugin for Claude, published in Anthropic's knowledge-work-plugins repository on GitHub, these belong to a background reference that is consulted once the workflow is already settled, since the workflow skills take precedence. That reference is the `zoom-general` skill, and its file is `partner-built/zoom-plugin/skills/general/SKILL.md`.